A dental group with four offices signs up for an appointment-reminder writer. The vendor creates a user profile for each office and tries to tie all four to the group's single Claude organization. The first succeeds, and the second is refused.

Linked billing, in beta as part of Claude Platform OAuth, calls each such tie a connection. An organization can hold only one connection to a given app at a time, and each of the app's user profiles can hold only one as well. A conflict returns `user_profile_already_linked`, and the start of `error_description` shows which side is taken:

- `This organization already has an active connection`: the organization is linked through another of the app's profiles.
- `This user profile already has an active connection`: the profile that was sent is linked to a different organization.

The second office hit the first case.